**Q: Do the Go and TypeScript MCP SDKs treat the issuer parameter differently? I maintain clients in both languages and want to know when each one rejects an authorization response.**

Their reference implementations of SEP-2468, the Model Context Protocol (MCP) proposal created 2026-03-25, follow the same logic. The Go SDK (go-sdk pull request #859) and the TypeScript SDK (typescript-sdk pull request #1957) both store the expected issuer before the redirect. Any `iss` (issuer) value that comes back is compared with it, and the proposal makes rejection on a mismatch unconditional. When `iss` is absent, they reject the response only if the authorization server advertises `authorization_response_iss_parameter_supported: true`. This describes the design as accepted in the Final SEP, and later changes appear in the current MCP specification.